**The `estrg_` prefix**

`estrg_` starts the ID of every External Storage, which is Anthropic's record of a bucket registered for customer-owned storage under Enterprise Frontier Safeguards (EFS, in beta). A full value looks like `estrg_01SDCCSbTxrXDpWc1phhtcfK`. The Admin API returns it in the `id` field of the registration response, and in the Python SDK it is available as `storage.id` on the object that `client.beta.organization.external_storage.create` returns. Hold on to it, because later steps of the setup use it.